There are two places that can steer a privileged `ant` CLI token toward a proxy or gateway instead of the Claude API itself. One is the shell, where `ANTHROPIC_BASE_URL` may name that intermediary; prefixing each command on the privileged profile with `env -u ANTHROPIC_BASE_URL` removes the variable for that call. The other is the profile, which, if it existed before, still holds the base URL of its first login. Once logged in, correct that stored value as well:

```sh
ant profile set base_url https://api.anthropic.com --profile admin
```